Opening a fresh Slack thread to get around a slow start in Claude Tag puts another session in line behind the one already waiting. The better move is to stay put: extra details posted in the original thread get picked up without further action. The request hasn't been lost, since its session exists and lacks only the compute to run on. Claude signals this state, on either an Anthropic-hosted or a self-hosted environment, with "Still waiting for available capacity — your request is queued and will start automatically."